**Q: If my C# MCP server starts up and can't fetch the token signing keys at all, I assume callers see a server error?**

Without extra code they see a `401`. When the server has never managed to download the authorization server's signing keys, ASP.NET Core's JWT bearer authentication answers `401` unless a handler changes that. The MCP authorization guide's C# example on .NET 10 changes it with this event in `AddJwtBearer`:

```csharp
options.Events = new JwtBearerEvents
{
    OnAuthenticationFailed = context => context.Options.ConfigurationManager!
        .GetConfigurationAsync(context.HttpContext.RequestAborted),
};
```

After an authentication failure, the handler asks for the configuration. If the keys were never downloaded, `GetConfigurationAsync` throws and the client receives a `500`. The status matters because a `401` makes an MCP client sign the user in again.